**Q: We put an LLM gateway between our developers' Claude Code installs and a cloud provider, and some requests fail upstream. What usually goes wrong in this setup?**

The most common cause is a format mismatch. Claude Code talks to your gateway in one of three API formats (Anthropic Messages, Amazon Bedrock InvokeModel, or Google Cloud's Agent Platform rawPredict), and the format it speaks decides what lands on your gateway. The provider behind the gateway may accept a different format from the one the client sent. Bridging that gap is the responsibility of your gateway. Start by comparing the format your developers have configured in Claude Code with the format your upstream provider accepts.